An organization that manages Claude Desktop through the Admin Console will find no setting there for importing cookies into the built-in browser, for one-time sign-in codes, or for client certificate hosts. The matching Claude Desktop on 3P (third-party deployment) keys, `builtinBrowserDataImportEnabled`, `builtinBrowserSignInCodesEnabled`, and `builtinBrowserClientCertificateHosts`, are unavailable in it. The browser's default site policy, allowed sites, and blocked sites are treated differently: for Admin Console organizations, `builtinBrowserDefaultDomainPolicy`, `builtinBrowserAllowedDomains`, and `builtinBrowserBlockedDomains` get their values automatically.